Yusuf manages conference-room equipment across three offices. He wants to know which rooms give the most trouble, but the endpoint he called returned a ranking of problems instead of rooms.

He mixed up two similar paths in the Dashboards tag of the Zoom Accounts API. The Accounts reference in the Zoom plugin, a partner-built Claude plugin in anthropics/knowledge-work-plugins, distinguishes them:

```
GET /metrics/zoomrooms                       List Zoom Rooms
GET /metrics/zoomrooms/{zoomroomId}          Get Zoom Rooms details
GET /metrics/zoomrooms/issues                Get top 25 issues of Zoom Rooms
GET /metrics/issues/zoomrooms                Get top 25 Zoom Rooms with issues
GET /metrics/issues/zoomrooms/{zoomroomId}   Get issues of Zoom Rooms
```

Word order matters: `zoomrooms/issues` returns the top 25 issues, while `issues/zoomrooms` returns the top 25 rooms with issues. Yusuf switches to `/metrics/issues/zoomrooms`, then adds a room's ID to that path to get its issues.